**Q: First month using Claude in production and I'm nervous about costs. Is there a screen showing the ceiling on what our organization can spend?**

There is. In the Claude Console, open the Spend limits page:

`https://platform.claude.com/spending/spend-limits`

A spend limit is the maximum monthly cost allowed for your organization's Claude API usage, and the API enforces it. It belongs to your usage tier, the level your organization is placed on automatically. Keep in mind that it's a cost figure covering a month. Throughput caps, counted in requests and tokens per minute, are called rate limits and are viewed separately at `https://platform.claude.com/spending/rate-limits`. Because an organization can move to a higher tier over time, revisit the Spend limits page when you update cost plans.